**The Offline access switch only grants permission to ask**

**Offline access**, on the **Permissions** tab of a Linked billing app (beta on Claude Platform), allows the app to ask for the `offline_access` scope. Turning it on is the first of two steps toward a refresh token, which obtains new access tokens without asking the customer again. The second step happens each time you send a customer to approve, when you ask for these scopes:

```
billing:attribution offline_access
```